Halfway through a sprint, an engineering manager needs two answers: is the team on pace to finish, and how much does it usually deliver compared with what it promises? The Canopy build plan, a specification for a JIRA-like app at `prompts/canopy/BUILD_PLAN.md` in Anthropic's archived repository anthropics/riv2025-long-horizon-coding-agent-demo, gives each question a chart on its reports dashboard.

The burndown chart covers pace. It plots story points remaining on the Y-axis against sprint days on the X-axis, with a gray dashed ideal line beside the actual line, and it indicates scope changes. The velocity chart covers the track record. It is a bar chart of the last 5-10 sprints that compares committed versus completed story points and draws an average velocity line. Clicking a bar shows that sprint's details.